**Integrity checks in data-consolidate**

The integrity checks of the data-consolidate skill, part of Anthropic's Claude for Manufacturing plugin, are tests run in code on every row of the consolidated plant dataset after the join. When a row fails a test, the failure is written as a named value in that row's `integrity_flags`, and a single row can hold more than one flag. These flags are separate from the skill's mismatch classes. None of them is fixed silently: each is counted in the figures block and reported with example rows.